**Q: What's the "notes hygiene" check in crm-autopilot?**

Notes hygiene is the seventh and last item in the deal review shown in the cleanup example for crm-autopilot, a skill in Anthropic's Small Business plugin that works with HubSpot deals. The check looks for conflicting notes from the last 90 days. That window is longer than the 14 days of email and calendar events the skill pulls for context. In the made-up "Acme Q2 Expansion" scenario, the review reports "No conflicting notes found in the last 90 days" and marks the item "No action," so nothing about notes is put to the user for approval.